**Delete Invite (Claude API)**

Delete Invite is the operation in the Claude API's organization Invites resource that deletes a pending invite to the organization. It uses the DELETE method, and the invite to remove is named by its ID in the `{invite_id}` part of the path. Get Invite uses the same path with the GET method.

```
DELETE /v1/organizations/invites/{invite_id}
```